The `cold-start-interview` skill in claude-for-legal's employment-legal plugin reads the company's current employee handbook during setup. From it Claude learns what has been promised to employees, which policies have jurisdictional variants (PTO accrual, final pay, leave), whether there are state supplements, and where the gaps are, meaning topics the handbook should cover but doesn't. The handbook then feeds `/policy-drafting` and `/hiring-review`, where every policy draft and offer-letter check is cross-referenced against the handbook's existing commitments.